An enrollment's `id` is the stable handle on a Claude Academy record of one member in one course: when the enrollment changes, the `id` doesn't. C# and Go expose it as `ID`, and Java as `id()`. Compare it with the IDs you stored to pair fresh Admin API results with earlier ones. That includes unchanged enrollments, which the `updated_at_gte` change filter can return again. The endpoint is open to Claude Enterprise organizations, but not where HIPAA readiness is enabled.